Every Monday, a logistics planner's Claude Desktop produces a summary of late shipments on a schedule. Her company has just moved the app to the Enterprise Admin Console, and this Monday nothing ran. Right after signing in, she had created a new scheduled task in the organization.

Automatic import, the console switch named **Automatically import earlier third-party sessions**, copies a user's earlier work on the same device into the organization. Each scheduled task arrives set to **Default model** and normally stays on or off as it was. The exception is her case: when a user has already made a scheduled task in the organization, their earlier tasks in the same tab (Claude or Code) can arrive turned off.

She should check her migrated scheduled tasks, turn the summary back on, and note that it is now set to **Default model**.